Nadia starts her on-call week by opening the team's end-of-sprint document. The open alerts she needs are somewhere between a paragraph on estimation habits and a debate about code review. Meanwhile, the retro meeting spent its time reading alert details aloud.

When prompting Claude Cowork for this material, the team should request the sprint retro and the on-call handoff as separate outputs. They serve different purposes: the retro is a conversation and the handoff is operational. Mixing them buries both.

The fix is in the wording of the request. Nadia's team asks Claude to "Write the sprint retro (shipped, slipped with reasons, themes worth discussing) and a separate on-call handoff (open alerts, toil, what the next rotation should watch)." The meeting gets its themes, and the next rotation gets a document of its own.